Sometimes an agent in Claude Managed Agents gets an error tool result and carries on, without the client ever being asked for approval. Under the `auto` permission policy this is what a server denial looks like. The client has nothing to confirm, and attempting a `user.tool_confirmation` for that call fails with a 400. The tool-use event identifies the case: `evaluated_permission` is `'deny'`, and `evaluation.evaluated_permission.reason_code` is either `'high_risk'` or `'indeterminate'`.